Testers at a fitness studio have sent Hana a list of bugs in the desktop app used for online classes. Sound, camera, screen sharing, the attendee list, messages and recordings all have complaints against them, and she wants the reference file for each area.

The partner-built Zoom plugin for Claude (GitHub repository anthropics/knowledge-work-plugins) includes a module map for the Electron Meeting SDK. Its "Core meeting controls" group lists six modules whose names line up with her six areas:

```
module-zoom_meeting_audio.md
module-zoom_meeting_video.md
module-zoom_meeting_share.md
module-zoom_meeting_participants_ctrl.md
module-zoom_meeting_chat.md
module-zoom_meeting_recording.md
```

The module names are the file names without the `module-` prefix and the `.md` ending, so the participants one is `zoom_meeting_participants_ctrl`. Hana can tag each bug with the matching module. Audio, video, share and recording also have separate `zoom_setting_` modules, which the map places under "Settings".